A `model` override inside `agent_with_overrides` in Claude Managed Agents replaces the agent's entire `model` object for that session. The `effort` level stored on the agent is therefore not carried over, and an override with no `effort` runs at the default effort level of the model it names. To choose a level, set `effort` inside the override's `model` object. A level that the model doesn't support returns a 400 error.